The metrics-review skill in Anthropic's product-management plugin specifies what the three middle rows of a product dashboard contain. Row two is the scorecard for L1 metrics, the product's health indicators, and it gives four items for each key metric: current value, change, target and status. Row three is a visual funnel that shows the drop-off at each stage. Row four covers recent experiments and launches, listing active A/B tests and recent feature launches together with their early metrics.